A build engineer is looking at a freshly translated codebase that has never been compiled. He wonders whether each agent that repairs errors should launch its own build. In the Claude Code Migration Kit they do not. Step 4, the compile step, is run by `prompts/05-survey-build.md` and starts with a single survey build, meaning one scripted run of the compiler across everything, which grades the whole translation.

The error list from that build becomes a machine queue sliced by module. Fixer agents work through the queue in parallel without compiler access. The restriction comes from configuration and not from a request: the bans are in `templates/settings.json`, which the human copied to the target repo's `.claude/settings.json` before prompt 03 and which stays active through this step.